**Reading versus changing: two kinds of access in Titan Email**

The Claude marketplace listing for the Titan Email plugin divides what Claude can do through Titan MCP, the integration that connects Claude to a Titan business email account, into reading and making changes. The two differ in scope and in the caution attached to them.

**Reading.** Claude can read the user's email, which the listing spells out as searching, opening messages and threads, and browsing folders and labels. Calendar availability, tasks and contacts are readable too. Ten listed tools cover searching and reading mail: `searchMsgs`, `searchThreads`, `getMsgBody`, `getThreads`, `getThreadMsgs`, `getFolders`, `getFolderMsgs`, `getLabels`, `getLabelMsgs` and `getLabelThreads`.

**Changing.** The listing names six kinds of change that Claude can make:

- sending and replying to email
- creating calendar events with invites
- creating and completing tasks
- creating folders and labels
- setting up mail filter rules
- applying labels to messages

**Where the warning falls.** Two of these changes carry an explicit caution. In the listing's words, "Sending email and creating events notify other people, so review these before approving them." The reason given is that the effects reach someone other than the account holder.

**One area on both sides.** Tasks appear under both reading and changing, and the four task tools reflect this split. `getTaskList` and `getCompletedTasks` belong with reading tasks, while `createTask` and `completeTask` correspond to creating and completing them.